A colleague met a small manufacturer at a trade show and handed the follow-up meeting to Rosa. When her weekly prep runs, the sales intelligence system has nothing at all on this company, and she needs to know what she will get instead.

The weekly-prep-brief skill in the partner-built Common Room plugin, in Anthropic's knowledge-work-plugins repository, treats this as the "No Common Room data" edge case in its briefing guide. The guide gives Claude three steps. First, note explicitly that Common Room has no data on the account. Second, run external web research. Third, recommend that the rep check with their team for offline context. For Rosa, the brief would state the gap plainly, include what the web research found, and suggest she ask her team, where her trade-show colleague may know things that were never recorded.